`download.tar` is the archive of the Terraform module for Enterprise Frontier Safeguards (EFS, beta) buckets on Google Cloud, which your Anthropic account team sends once your organization is approved as a platform. Unpack it like this:

```bash
mkdir module && tar -xf download.tar -C module
```

Then check the files as `module/cms-setup/README.md` describes. Setup calls for Terraform 1.9 or later, along with `jq`, the `ant` CLI, and the gcloud CLI signed in with `gcloud auth login`.